**Q: How long does an upload to Claude's Files API stick around? And if I remove one by mistake, is there a trash folder I can restore it from?**

A file uploaded to the Files API, the file storage part of the Claude API, lasts until you delete it. In the Anthropic Python SDK, you delete it by passing its file ID, the identifier returned at upload:

```python
client.files.delete(file_id)
```

There's no restoring afterward, because a deleted file can't be recovered. Before you run that call, check that none of your requests still use the ID. A request that names a deleted file fails with a 404 error, so when you're replacing a file, switch your requests to the new file's ID first.